**Question:** Grepped our Helm values for the Claude Enterprise MCP tunnel: no `caSecret`, no `serverCertSecret`. So where did the CA come from, and how do we replace it?

**Answer:** The setup component created it. When neither `caSecret` nor `serverCertSecret` appears in the Helm values, the tunnel was deployed without a supplied certificate, and the certificate authority (CA) replacement to follow is "Replace the CA that setup created". On Docker Compose, the sign of the same situation is `--register-ca` on the `setup` service.

Two cautions apply. If either of those two Helm values is set, this procedure is the wrong one and you need another. Also, every `kubectl apply` or Kustomize install uses "Replace the CA of your server certificate" with the Helm steps.